`approval.note` is an optional field in the geometry estimate contract of Anthropic's claude-for-manufacturing plugin, typed as a string or null. It records what the estimator changed or ruled on when reviewing the estimate, which is the plant's reading of a part from the customer's drawing. The contract gives two examples of such content: a corrected datum and a removed operation. In the contract's sample draft estimate it appears as null:

```yaml
approval:
  status: draft
  by: null
  at: null
  note: null
```